**Where a spreadsheet built in Claude can be used**

People who want to work on a tracker or budget with Claude can do so from the web, from desktop, or on mobile through Claude for iOS and Claude for Android. Claude Code is the exception: the spreadsheet isn't offered there. The feature with this platform coverage is Claude Sheets, a beta that requires a Pro, Max, Ultra, Team, or Enterprise plan and, on Enterprise, has to be turned on first in Organization settings > Artifacts.